**The 12-digit account ID and verification role in a CVP application**

A 12-digit account ID is the detail to enter, and a verification role is the thing to create, by way of the launch link or the command that Anthropic's Verification Portal supplies. When Amazon Bedrock is involved, Claude Platform on AWS gets linked first and Bedrock second, and Bedrock is an option only with a data retention exemption covering the program. These are the AWS steps for linking a cloud account to apply for the Cyber Verification Program (CVP).